A researcher has a long-running Ruby process that labels thousands of museum catalog entries with Claude, holding its progress in memory. His routine after refreshing his sign-in credentials has been to kill the process and start it over, losing his place each time.

That restart is unnecessary with the Anthropic Ruby SDK. For a sign-in made with `ant auth login`, the SDK doesn't renew the stored access token itself, but it does read a renewed token on its next request to the Claude API. The researcher can leave the process running and renew from another terminal:

```bash
ant auth print-credentials --access-token > /dev/null
```

The command renews and saves the token if it has expired or expires within 2 minutes. The next request that the labeling process sends uses the new token.